**`remoteFileDownloads` in a profile of only app-behavior keys**

`remoteFileDownloads` takes precedence over other sources when the Claude Desktop profile that holds it contains only app-behavior keys, meaning no other kind of key such as an inference provider or bootstrap key. The profile's value then beats the value from the Enterprise Admin Console, a bootstrap server, or the in-app configuration window. The user's or the console's configuration stays in place. The key, which requires Claude Desktop 5.1231.0 or later, governs downloads from SSH hosts and WSL Code sessions.